**Preserving the prompt cache while tools are discovered**

Most providers cache the prompt prefix, `tools` array included, so a Model Context Protocol (MCP) host that loads definitions on demand (progressive discovery) should protect that prefix. Servers should be disconnected at the boundary between conversations and not turn by turn. For newly found definitions there are two approaches. The host can add them after the cache breakpoint and leave the order of the `tools` array alone. Alternatively, it can keep the array from ever changing by sending all calls through one stable meta-tool, `call_tool({name, args})`.